An agent that must retain context from one conversation to another, without holding everything in its context window, can save and retrieve information in a persistent file directory; on the Claude Platform that is the memory tool. An agent that needs to filter context, analyze data or perform calculations mid-conversation can run code in a sandbox, which Anthropic supplies as the code execution tool. Both reached general availability in February 2026.